The `/claim-chart` skill in Anthropic's claude-for-legal repository has a proactive rule for three states in civil mode. If the practice profile's `## Company profile → Core jurisdictions` or the active matter's `matter.md` names Delaware, New York or California, Claude is told to surface the state-specific formulation of the elements alongside the baseline, without first asking whether the jurisdiction differs. The skill calls these states the three most common commercial fora. Its reason: "The user shouldn't have to teach the skill the local rule; the skill should offer it and let the user choose."